Two things can stop a Claude Enterprise user whose group shares a monthly budget. One is that the user's personal monthly spend limit has run out. The other is that no shared money remains in any pool the user can draw from. Either can happen, since each request is counted against the personal limit and the shared amount alike. The shared amount is the pooled group budget, in beta for Enterprise organizations.